`find_standards_progression_from_standard` is the Learning Commons Knowledge Graph tool that the `k12-lesson-plan-creation` skill calls to find a math lesson's prerequisite:

```
find_standards_progression_from_standard(caseIdentifierUUID, direction="backward")
```

Here `caseIdentifierUUID` identifies the lesson's standard. From the result, Claude extracts the single primary prerequisite standard, verbatim, and places it under LEARNING GOAL in the lesson plan. The skill describes this step as non-negotiable and says that not naming the prior standard is a critical failure.